**Auto-pagination (Anthropic Python SDK)**

Auto-pagination lets one loop cover every page of a Claude API list method. List methods are paginated, and the Anthropic Python SDK fetches more pages as needed while a `for` loop runs. The async client, `AsyncAnthropic`, does the same with `async for batch in client.messages.batches.list(limit=20):`. This example collects Message Batches across all pages.

```python
from anthropic import Anthropic

client = Anthropic()

all_batches = []
for batch in client.messages.batches.list(limit=20):
    all_batches.append(batch)
print(all_batches)
```